**Q: My team lead wants an RFC from me and I've never written one with AI help. Is there a walkthrough from Anthropic for this, and how long would it take?**

Yes. Claude Academy has a use case called "Write the design doc or RFC." It is an engineering workflow done in Claude Cowork and is listed at about 10 minutes. The result is a structured proposal that already has prior art (what was tried before) and the trade-offs between approaches filled in. You connect your tools, point Claude at a folder holding your template and notes, and give it a prompt describing the change you want to propose. You then add the parts that only you know.